**`Authorization: Bearer` in the Anthropic SDKs and CLI**

`Authorization: Bearer <key>` is the HTTP header that carries your API key in the Anthropic SDK and `ant` CLI releases that use Claude API version `2026-10-21`. It takes over from `X-Api-Key`, the header that earlier releases used for the key. The change is in what these clients send: the Claude API accepts a key in either header.

```text
# Before
X-Api-Key: <key>

# After
Authorization: Bearer <key>
```